One performance effect of customer-managed encryption keys (CMEK) is a small possible delay on stored data. Anthropic encrypts that data with data keys, and under CMEK your key wraps (encrypts) and unwraps them inside your key management service (KMS). Every wrap or unwrap is a round trip from Anthropic to the KMS and back, which can add a little latency to both reads and writes.